The presenter has ended the screen share, and Aiko, a QA tester reading the code of her team's capture app, wants to confirm that the app lets go of the stream and closes its output file.

The Windows Meeting SDK example in the partner-built Zoom plugin, in Anthropic's knowledge-work-plugins repository, does both in `stopShareCapture()`. First it calls `unSubscribe()` on the `IZoomSDKRenderer`, the object that was subscribed to the share. Then it calls `disableFileOutput()` on the share renderer delegate, which closes the file if it is open and turns off writing. Each call runs only when its pointer is set.

```cpp
void stopShareCapture() {
    if (g_shareRenderer) {
        g_shareRenderer->unSubscribe();
        std::cout << "Unsubscribed from share" << std::endl;
    }

    if (g_shareDelegate) {
        g_shareDelegate->disableFileOutput();
    }
}
```